**Our Claude proof-of-concept worked nicely, but it has been stuck for ages trying to reach production. Is that common, and what usually causes it?**

Anthropic's case study on Workato, an agentic orchestration company, says enterprise AI projects often stall at this stage, before they deliver value. Teams want Claude connected to systems such as Salesforce for customer data, ServiceNow for IT tickets and Workday for employee information, and three obstacles get in the way. First, a pile of application-specific integrations overwhelms the model's context window. Second, open source connectors don't meet security requirements. Third, there is no clear way to let users reach corporate data without exposing credentials or creating compliance risks. The case study describes the result as projects with real business value left stuck in pilots.